**Q: Which fields in a response block tell me "this is a desktop action" and "this is the action to run"? Using `computer_toolset_20260801`.**

Two fields, read together. `"toolset_name": "computer"` marks the `tool_use` block as a computer action, and `name` says which of the toolset's 17 member tools Claude wants. The `input` object holds that member's parameters and nothing more, so there is no `action` field to read.

```json
{
  "type": "tool_use",
  "id": "toolu_01Sb4g7TkY9wLu3pX6zM8eQc",
  "name": "key",
  "toolset_name": "computer",
  "input": { "text": "Tab", "repeat": 4 }
}
```

Route on the pair (`toolset_name`, `name`). A name alone is ambiguous, because a custom tool in the same request might also be called `key`. A later toolset version can add members too.